**`main.log` doesn't record every status line failure of the same kind**

Claude Desktop on third-party (3P) writes entries about its status line, the line of organization text above the message box, to `main.log` on the user's device. It doesn't log every failure of the same kind. For that reason, an administrator who is troubleshooting through the `sessionStatusLine` entries should restart Claude Desktop after each fix. Without a restart, a quiet log doesn't prove that the failure has stopped.